To find out whether a workload reaches the Claude API through a static API key or through Workload Identity Federation (short-lived tokens exchanged from an identity provider's JWT), you need to see which source the Anthropic SDK selected from its credential precedence order. One option is reading the SDK's debug logs. The other is the CLI command that names the winning source, run inside the workload itself: `ant auth status`.